**Why blocking loopback alone does not protect local services in srt**

A server listening on `0.0.0.0` is reachable through the machine's LAN or global address just as it is through loopback. For that reason Anthropic Sandbox Runtime (srt) will not dial an allowed hostname at any address currently assigned to one of the host's own interfaces. The proxy likewise rejects answers matching an IP literal from `deniedDomains` (respecting that entry's `:port`, if present) or an entry in `deniedResolvedAddresses`. The mechanism doing this is srt's resolved-address check.